**Adding project management and CRM to Claude**

Project management and customer relationship management (CRM) are the two functions that one Claude marketplace entry brings together. The coverage runs from tasks, projects, boards and forms to workflows, milestones, dependencies and critical paths, and it extends to dashboards, portfolios and portfolio status across projects. That entry belongs to monday.com, and its address is claude.com/marketplace/plugins/monday, where it can be added to Claude.